Dr. Okafor, a veterinarian, is in appointments most of the afternoon with her laptop shut in a drawer. She would like office tasks to progress during those hours, but she dreads a tool that buzzes her phone every few minutes.

Anthropic's Claude Duet, a proactive agent in research preview, addresses both concerns. It works on its own computer in the cloud, using apps that the user connects, so the task runs there and not on her closed laptop. It messages the user when it is done or when it needs a decision. As for interruptions, Anthropic says that although Claude Duet is always on, it uses good judgment about when it reaches out and knows what can wait. In practice she would connect the apps that she wants it to use, tell it what she needs, and expect a message at completion or at a decision point.